Besides global registration through `trace.setGlobalTracerProvider(provider)`, the Anthropic TypeScript SDK offers a direct route for supplying an OpenTelemetry tracer provider: give it to the client itself. Code that already holds the provider in a variable passes it while calling `new Anthropic(...)`. The property for this is `tracerProvider`, nested in the constructor's `openTelemetry` option.

```typescript
// provider: a TracerProvider created earlier
const client = new Anthropic({
  openTelemetry: { tracerProvider: provider },
});

const message = await client.messages.create({
  model: "claude-opus-5-6",
  max_tokens: 1024,
  messages: [{ role: "user", content: "Hello, Claude" }],
});
```